A real-estate listings site has a status screen for the agent that refreshes neighborhood guides each week. Every launch should show either a way to watch progress or a reason that nothing started. The developer has been matching launches to sessions by comparing timestamps.

In Claude Managed Agents (beta, `managed-agents-2026-04-01`), the deployment run record, written for each trigger attempt of a scheduled deployment, already makes that link. A successful run carries the `session_id` of the session it created, and the screen follows that session in the usual ways, through the event stream or webhooks. A failed run has `session_id: null` and an `error` whose `type` explains why session creation was rejected. In Python:

```python
for run in client.beta.deployment_runs.list(deployment_id=deployment.id):
    if run.session_id:
        print("started", run.session_id)
    else:
        print("rejected", run.error.type, run.error.message)
```